**Migrating to AWS: do we lose any models?**

*We're moving an agent from the Claude API to Claude Platform on AWS. In my experience the cloud-hosted option usually supports a shorter model list. Should I expect that for webhooks?*

Not for this feature. Webhooks, which notify your endpoint of major state changes so you don't have to poll, have the same listed support on Claude Platform on AWS as on the Claude API. On both, the API is Claude Managed Agents, the status is beta, and all models are covered.

Because the status remains beta on Claude Platform on AWS, the required beta header is still `managed-agents-2026-04-01`. The move doesn't narrow the listed model coverage, and it doesn't take webhooks out of beta.